**I set `--capacity 4` on my Claude Code self-hosted runner, so each session gets a quarter of the container's CPU and memory. Is that how it works?**

It isn't. The `--capacity` flag only limits the number of sessions the runner executes at the same time. The runner doesn't split CPU or memory into shares, so all four sessions draw on the container's resources together.

The practical risk is memory, since one session's usage can end the others when they reach a shared limit. To prevent that, run one session per runner, at `--capacity 1`, with each runner under its own memory limit. Claude Code self-hosted environments, which run cloud sessions on runners in your network, are in public beta on Team and Enterprise plans.